# Design note: a usage and failure dashboard for Claude for M365

**Scope.** The dashboard reads spans that the add-in for Excel, PowerPoint, Word and Outlook sends to a custom OpenTelemetry collector, available to Claude Enterprise organizations and to direct-provider deployments on Amazon Bedrock, Google Cloud Vertex AI, Microsoft Foundry, or an LLM gateway.

**Usage panel.** It draws on `agent.stream`, the span for each main-conversation model call. Billed tokens come from `input_tokens` and `output_tokens`, grouped by `model`. `agent.message_count` shows how long the conversation was when the stream started. Calls whose `stop_reason` is `max_tokens` are listed beside the `max_tokens` attribute, the output limit requested.

**Model failure panel.** Failed calls are grouped by `error.name`, the exception class name. `APIUserAbortError` means that the user stopped the call. `Aborted` means that the add-in abandoned it for a retry, a conversation reset, or a task pane that closed or reloaded. Each gets its own row. The panel does not key on `request_id`, which is absent on failed calls. Where present, that value is the `id` of the message the provider returned, and it is not the `request-id` response header.

**Tool failure panel.** It counts `agent.tool_execution` spans where `tool.success` is `false`, split by `tool.error_type`. Rejections are shown separately: when `tool.accept_decision` is `manual`, approval was required before the run, and a decline or a Stop before answering yields `user_rejected`. The value `auto_accept` means that no approval was required at start, as for most read-only tools.

**Script errors.** Failed `execute_office_js` calls are broken down by `tool.office_error_code`, with Office.js values such as `InvalidArgument`, `other` for unrecognized codes, and the add-in's own `blob_not_found` for a script that tried to attach an image it did not have. A row for spans without a code holds cases such as JavaScript errors.